**A bucket accepts writes but is still marked as failing**

Working writes don't guarantee that a customer-owned storage bucket passes Anthropic's daily check: a changed setting, such as a newly added lifecycle rule, fails it too. A repair also tends not to show until the following check succeeds. To confirm recovery, fetch the bucket from the Claude Admin API with `anthropic-beta: efs-2026-10-01` instead of waiting for the beta organization webhook `external_storage.recovered`, which may never come. The field to read is `status.healthy`, and it typically remains `false` until that passing check.